Priya maintains the infrastructure for a small translation agency. Her agent's skill files sit in a folder inside its sandbox, and she wants to point the agent at that folder from Terraform. She first considered `/mnt/memory/skills`.

That location is not allowed. In the Anthropic Terraform provider (`anthropics/anthropic`, in public beta), the `anthropic_beta_bedrock_agent` resource defines a Managed Agents agent on Amazon Bedrock. Its `skills.sandbox_path` block has an optional `path` string, the absolute path of the folder. The path can't be `/mnt/memory` or anything under it, because sessions write there. It is also limited to 1024 printable ASCII characters, with no ".." segment and no template variable.

Priya uses a plain absolute path elsewhere and adds this line inside the resource:

```terraform
skills = [{ sandbox_path = { path = "/workspace/skills" } }]
```